Before connecting her tutoring agent to any remote service, student developer Amara wants to see its monitoring data on her own laptop. Her idea is to have the Claude Agent SDK app print that data straight to the terminal.

She should not set `console` as an OpenTelemetry exporter value when running through the Agent SDK. The `console` exporter writes telemetry to standard output, and the SDK uses standard output as its message channel. The value to use with the SDK is `otlp`, which sends data over the OpenTelemetry Protocol.

For local inspection, Amara runs an OpenTelemetry Collector on her machine and points `OTEL_EXPORTER_OTLP_ENDPOINT` at it. Along with that endpoint, she sets:

```bash
export CLAUDE_CODE_ENABLE_TELEMETRY=1
export OTEL_METRICS_EXPORTER=otlp
export OTEL_LOGS_EXPORTER=otlp
export OTEL_EXPORTER_OTLP_PROTOCOL=http/protobuf
```